**Q: We rewrote the prompt in our Claude app and want to know whether v2 beats v1. Quality is pretty subjective here. Should we score both from 1 to 10 and subtract?**

A pairwise blind comparison will tend to be more accurate. In this method, a judge model reads the input and two candidate outputs, typically the current system's and a baseline's, and picks the better one. You can optionally give it a short rubric.

When criteria are fuzzy, this tends to beat scoring each side alone and subtracting, because judges answer "which of these two is better" more reliably than they place one output on an absolute scale. It suits inherently comparative questions, including v1 vs v2 and a model migration.